**Reference card: which field to read on Compliance API group and person records**

The Compliance API describes a Claude Enterprise organization through several record types, and the same `user_...` identifier sits in a different place on each.

| Record | Person's ID | Email |
| --- | --- | --- |
| Group member | `user_id` (top level) | `email` (top level) |
| User preference (beta, Claude Enterprise only) | `id` inside `user` | `email_address` inside `user` |

| Session type | Field to compare with a member's `user_id` |
| --- | --- |
| Local session | `user.id` |
| User-owned remote session | `user.id` |
| Agent-owned remote session | `started_by_user.id`, which has a human's ID only when one is recorded |

**Using the ID as a filter.** The Activity Feed, the chat list and the remote session list accept a member's `user_id` without modification.

**Finding a display name.** Look the person up in the organization users list to get the full name.

**Reading the group itself.** A group record has an ID prefixed `rbac_group_`, and two of its fields deserve attention:

- `source_type` records how the group came to exist. The value `scim` means an external identity provider synced it through SCIM (System for Cross-domain Identity Management), and `direct` means it was created manually in claude.ai.
- `roles` is an array of assigned role IDs, such as `rbac_role_01N2pQrS8tUvWxYz5AbCdEfGh`. Resolve them against List Compliance Roles, which returns the same IDs.

**Going beyond the role ID.** For the permissions a role holds today, call List Compliance Role Permissions. For how assignments and permissions changed over time, query the Activity Feed for role-based access control activity types, `rbac_role_assigned` and `rbac_role_permission_added` being two examples.